# Questions and answers: what interrupts a running Claude Desktop app under the Enterprise Admin Console?

The Enterprise Admin Console delivers Claude Desktop 3P settings from Anthropic, and the app sends its model requests to the organization's inference provider. An app that is already open carries on through most events.

**Does the app stop if the connection to Anthropic drops?**
No, a running app keeps working. Launch is the sensitive moment: without access to `api.anthropic.com`, the app can't connect to the inference provider until it has downloaded the configuration.

**Do conversations end when the Claude sign-in expires?**
They continue, and the app retains its current settings. Expiry comes about once a month, and the app asks for a new sign-in the next time it launches. Until the user signs in, no configuration changes are downloaded and no usage analytics are reported.

**Does removing a user cut off their open app?**
It doesn't. Anthropic revokes the Claude Desktop sign-in to that organization, but the running app is not interrupted and access to the inference provider remains. To halt model requests, end the person's access at the provider or identity provider as well.

**Can an administrator swap the connection in the middle of a session?**
No. Connection and credential settings never change in a running session, with the model list as the one exception.

**So what can interrupt a session?**
Removing a workspace folder, or making it read-only, starts to apply ahead of the relaunch and can interrupt running sessions. Some changes to the allowed and blocked plugin MCP servers likewise start to apply before the relaunch.